**`GET /api/v2/spaces/{id}/permissions` (Confluence Cloud v2)**

`GET /api/v2/spaces/{id}/permissions` is the Confluence Cloud v2 endpoint that returns a space's permission grants, with `{id}` being the space's numeric ID. Every result has two parts: a `principal` object with `type` and `id` fields, and an `operation` object with `key` and `targetType` fields. The endpoint reference of the confluence-api skill, in Anthropic's claude-tag-plugins repository, shows the shape of each result as:

```
{principal:{type,id},operation:{key,targetType}}
```